Two colleagues disagree about where their target protein's domain begins and ends. The expression scientist plans to produce one residue range for the binding assay, while the modeller has been working with a slightly longer stretch and suggests settling the matter after the designs come back.

The guide for Binder Gauntlet, Anthropic's Claude Code skill for designing de novo miniprotein binders, says to settle it first. The target sequence supplied to a run should be the exact construct, meaning the precise piece of protein, that would be expressed for an assay. The guide's reason is short: "Every score uses this chain, so decide it first."

In practice the pair agree on the assay construct before the session, then supply it as a UniProt accession with its residue range and a FASTA file. This is one of the run's required inputs.